**My enum blew up on a `control` value I'd never seen**

*I modeled `control` and `action` from the Compliance API's Security posture activities as closed enums. Should I just keep adding members whenever something throws?*

Drop the closed enums. Code that reads Security posture activities from the Activity Feed should pass through any value of `control`, `action`, or another field that it does not recognize. It should also ignore unexpected fields and treat a missing key the same as a `null` value. In Python, `dict.get` covers that last rule, since it returns `None` in both cases:

```python
def summarize(activity: dict) -> dict:
    return {
        "control": activity.get("control"),
        "action": activity.get("action"),
        "status": activity.get("status"),
    }
```

Unknown values flow through untouched, and extra keys cause no error.